The `resources` array of a Managed Agents session object, as returned by the beta Claude API endpoint `POST /v1/sessions`, holds entries of three types. A `github_repository` entry has a `url`, a `mount_path`, and an optional `checkout` that is either a branch checkout or a commit checkout. A `file` entry has a `file_id` and a `mount_path`. A `memory_store` entry is a memory store attached to the session.